**What does first-time setup look like for Superclock in Claude, and do I need an iPhone for it?**

Setup is handled by `superclock-onboarding`, one of the skills in the Superclock plugin from the Claude marketplace. It has two steps in order: connect Superclock, then check that a device is signed in. That device is an iPhone, or, for timers, a Mac. The Mac option is given for timers specifically, while Superclock's alarms are described as real alarms on an iPhone. The `superclock-onboarding` skill is meant to be used in situations that include a person connecting Superclock for the first time and a person asking what Superclock can do.